"[Domain] Tables" is the title of the reference-doc template that Anthropic published in its June 3, 2026 article "How Anthropic enables self-service data analytics with Claude." It structures the per-domain documents that Anthropic's analytics agent loads, and these documents are written for retrieval by an LLM. The template's headings are:

```markdown
# [Domain] Tables
## Quick Reference
### Business Context — [what this domain means in plain words]
### Entity Grain — [what one row represents]
### Standard Hygiene Filter — [the filter every query in this domain applies]
## Dimensions
## Key Tables
## Gotchas
## Best Practices / Common Query Patterns
## Cross-References
```